A game studio's repository comes with its own MCP server configuration, which gives Claude tools for the team's asset tracker. Kofi also set up a second server for himself. After he signs in to the studio's organization from Claude Code, neither one is used, though his configuration hasn't changed.

The explanation sits on the **Connectors** page of the Enterprise Admin Console. If **Allowed plugin MCP servers** is filled in, Claude Code ignores the MCP servers that developers or their projects set up themselves. The studio's admin filled in the field for Claude Desktop, and Claude Code follows it for signed-in developers. Kofi's own settings files can't override a console setting.

An admin who plans to turn on sign-in from Claude Code opens **Organization settings > Desktop 3P** beforehand and checks whether this field's value works for developers who depend on their own servers.